Teams that run Claude on Google Vertex AI or Amazon Bedrock lack one option for working with documents: uploading a file ahead of time and pointing messages at its stored ID. Python code that calls `client.files.upload` and then passes a `file_id` in a content block depends on that option. The feature missing from both platforms is the Files API.